To keep a brewery's recipe-scaling agent away from internal systems, its developer fills the block list with every private network range he can think of. He leaves out the cluster's Kubernetes API endpoint, which has a public address.

The list is `egress.clusterCIDRs` in the values file of `cma-sandboxes`, the Helm chart that runs one sandbox per self-hosted Claude Managed Agents (beta) session. His entries repeat work that is already done, since the chart blocks the private address ranges on its own. The setting exists for the remaining addresses of yours that sandboxes must not reach, and the Kubernetes API endpoint is a typical one.

```yaml
egress:
  clusterCIDRs:
    - 203.0.113.10/32     # your cluster's Kubernetes API endpoint
```

The address shown is an example; he should enter his own endpoint and any other addresses of his outside the private ranges.